# Help desk questions about Claude Desktop on Claude for Government

**Sign-in timed out, or the browser says the code expired. What now?**
Claude Desktop waits about five minutes for sign-in to finish and then stops. Have the user start sign-in again, which issues a fresh code.

**The user signed in, yet no models are listed. Should we redeploy the profile?**
No, nothing is wrong with the device's configuration. An empty model picker means the user has no seat tier, or none of that tier's models is available in Claude for Government. The same cause lies behind a **Configuration can't be used** or **Your organization's settings can't be used** banner whose **Details** or **Copy report for IT** text says the provider returned no usable models. Ask an organization owner to check the user's seat tier on the Users page and the tier's models on the Seat tiers page.

**A Mac says "Ask your IT administrator to put every Claude setting in this Mac's machine profile" at launch. Why?**
Its user-level profile sets keys that the computer-level profile lacks. On versions earlier than 19.9903.0, the equivalent box begins "Claude's settings on this Mac need attention from your IT administrator". Copy the keys into the computer-level profile or remove the user-level profile, then fully quit and reopen the app.

**Can we keep users across the fleet from seeing Apply settings from your organization?**
Yes. The prompt appears when the bootstrap address, which tells the app where to reach Claude for Government, was entered in the app or set per user and the user hasn't clicked **Allow**. Delivering that address through machine-wide device management stops it fleet-wide.